A backend developer at a logistics firm bookmarked an Anthropic example months ago: a small server that exposes hosted agents as tools. Opening the bookmark today, she finds only a short notice and no code, and she wants to know where the project went.

The example is the Managed Agents MCP server, which used to live at `managed_agents/cma-mcp` in the anthropics/claude-cookbooks repository. Claude Managed Agents is Anthropic's hosted runtime for stateful, tool-using agents. The server has moved to the Claude Quickstarts repository and now lives at `claude-quickstarts/managed-agents/mcp-server-typescript`:

```
https://github.com/anthropics/claude-quickstarts/tree/main/managed-agents/mcp-server-typescript
```

She should update her bookmark to that address. The old `cma-mcp` folder in claude-cookbooks now carries a README titled "Managed Agents MCP server has moved", which points to the new location and lists the setup changes for people who ran the old version.